**The Movena Plugin for Claude: Two Audiences Compared**

Movena is a plugin in the Claude marketplace, listed at claude.com/marketplace/plugins/movena, that connects Claude to Movena. Its listing describes two groups of users, and each group brings different questions to Claude.

| | Gym owners and staff | Gym members |
|---|---|---|
| What they ask Claude about | Leads, member check-ins, bookings and their gym | Their own training |
| Focus of the questions | The gym they run or work at | The individual member |
| Type of access | Read-only | Read-only |
| Condition for use | The user's approval in Movena | The user's approval in Movena |

The first two rows show where the groups differ. People who own or staff a gym have four named topics: leads (prospective customers), check-ins by members, bookings, and the gym itself. Members have one named topic, which is their own training.

In the last two rows the groups are alike, because the listing states its two limits once, after describing both audiences: "Read-only, and only with your approval in Movena." Read-only means that the connection is for looking information up, not for changing it. The approval condition names the place where permission is given, which is Movena. By the listing's account, then, an owner asking about bookings and a member asking about training both use a connection that reads without writing and that depends on approval granted in Movena.